**Case study: three people and one skill library**

A team maintains a library of skills on Claude Models on Google Cloud (Anthropic managed). Each member holds one predefined Google Cloud IAM role.

**Marcus reviews skills with `roles/claude.viewer` (Claude Viewer).** The role has every `get` and `list` permission on workspace resources. `skills.list` shows him the library, and `skills.get` covers the rest of his reading: `GET /v1/skills/{skill_id}`, the version listing at `GET /v1/skills/{skill_id}/versions`, a single version at `GET /v1/skills/{skill_id}/versions/{version}`, and that version's `/content`. He can download files and read message batch results too. Sending a test prompt is beyond his role, because `POST /v1/messages` needs `messages.create` and `POST /v1/messages/count_tokens` needs `messages.countTokens`, and Viewer includes neither.

**Yuki authors skills with `roles/claude.user` (Claude User).** The three write permissions, `skills.create`, `skills.update`, and `skills.delete`, belong to User and Admin only. Her week uses each of them:

```
New skill:       POST   /v1/skills                                skills.create
New version:     POST   /v1/skills/{skill_id}/versions            skills.update
Remove version:  DELETE /v1/skills/{skill_id}/versions/{version}  skills.update
Remove skill:    DELETE /v1/skills/{skill_id}                     skills.delete
```

The middle rows deserve attention: adding or removing a version counts as updating the skill, so `skills.create` and `skills.delete` don't apply there. Yuki also holds both Messages permissions.

**Sam runs the account with `roles/claude.admin` (Claude Admin).** Sam can do whatever Yuki can. The difference lies in permissions checked on the Anthropic organization, such as `externalKeys.*` and `usageAnalytics.list`. All five skill permissions are already in Claude User, so Admin adds nothing for authoring.